An IT technician at an architecture firm replaced a project manager's laptop over the weekend. On Monday, her conversations with Claude and several projects are gone. The firm runs Claude Desktop on third-party (3P), which keeps conversations and settings on the device, and the technician had copied her application-data directory and related folders to the new machine.

When chats, tasks, Code sessions, or projects are missing after such a copy, the technician checks three things:

- **Ownership:** the user owns the copied files.
- **The `ant-did` file:** this file in the application-data directory has the same contents as on the old device.
- **The organization:** with MDM, both devices' managed configurations set the same `deploymentOrganizationUuid`, or neither sets it. With the Enterprise Admin Console, the account menu at the bottom of the sidebar shows the same organization as on the old device.

Her data stays on the old laptop, which the firm keeps until the move is finished.